**Asking Claude for JSON output from an OpenAI SDK**

Requesting formatted JSON from Claude with an official OpenAI SDK means supplying a schema. A request that asks for the schema-less `json_object` format fails with status 400 on the OpenAI SDK compatibility layer of the Claude API, and so does one that asks for `text`. To be accepted, the `response_format` field must specify `json_schema` and have `strict: true`.